# Briefing: files, hubs and exhibitors in the Zoom Events API

**Subject.** This briefing covers three tags from the Events API reference in the partner-built Zoom plugin for Claude: Files, Hubs and Exhibitors.

**Files.** All three file operations are POST requests, and none of their paths contains an event ID. `uploadEventFile` at `/zoom_events/files` uploads an events file. `uploadMultipartEventFile` at `/zoom_events/files/multipart` uploads events multipart files. The multipart file upload is initiated and completed at `/zoom_events/files/multipart/upload`.

**Hubs.** Listing hubs is GET `/zoom_events/hubs` (`getHubList`). A given hub's videos come from GET `/zoom_events/hubs/{hubId}/videos` (`ListHubVideos`). Its hosts live at `/zoom_events/hubs/{hubId}/hosts`, where GET (`gethubhostList`) lists them and POST (`createHubHost`) creates a new one. Removal goes through DELETE `/zoom_events/hubs/{hubId}/hosts/{hostUserId}` (`deleteHubHost`).

**Exhibitors.** These paths are nested under an event. At `/zoom_events/events/{eventId}/exhibitors`, GET (`getExhibitors`) lists exhibitors and POST (`createExhibitor`) creates one. An individual exhibitor at `/zoom_events/events/{eventId}/exhibitors/{exhibitorId}` can be fetched with GET (`getExhibitorInfo`), changed with PATCH (`updateExhibitor`) or deleted with DELETE (`deleteExhibitor`). The tag also holds `ListSponsorTiers`, a GET to `/zoom_events/events/{eventId}/sponsor_tiers`.

**Before implementing.** According to the plugin's reference, each operation defines its own scope names, which are frequently granular. The exact scopes should be confirmed on the Zoom API Hub operation page first. Path names should be taken from the reference file, which exists for endpoint discovery and inventory. The plugin's `../examples/` folder illustrates orchestration patterns and is not the canonical place for path names.